**Q: What exactly does a code grader check in a Claude prompt eval?**

Two criteria. A code grader is the programmatic part of a prompt evaluation, as opposed to a model that judges the answer.

The first criterion is format compliance. Claude's output should hold only the format you requested, whether that is Python, JSON, or a regex, with no explanation attached.

The second is valid syntax. The question here is whether the output can actually be parsed or compiled successfully.

Suppose a test case asks Claude for a JSON object. A reply that adds a sentence of explanation before the object misses on format compliance, and an object with a missing closing brace misses on valid syntax.